Each of Claude's administration APIs has its own job. The Admin API manages the organization: members, workspaces and Developer API keys in Claude Console, and members and groups in Claude Enterprise. The Usage and Cost Analytics API reports tokens and cost for either kind. The Analytics APIs report Claude Code use or how people use Claude in Claude Enterprise. The Compliance API reads activity records, plus chats and files in Claude Enterprise. A program obtains a credential before using any of them.